Adding people to or removing them from a Zoom Revenue Accelerator team involves four admin OAuth scopes. Members are assigned with `zra:write:team_members:admin` and unassigned with `zra:delete:team_members:admin`. Managers are unassigned with `zra:delete:team_managers:admin`. Assigning managers breaks the naming pattern: the granular-scopes reference in the Zoom plugin, from Anthropic's knowledge-work-plugins repository, writes that scope with "manages" in place of "managers", as `zra:write:team_manages:admin`.